**Finding `item_id` and `user_profile_id` in a Claude API review case**

A compliance review case, the record of an organization's messages that Anthropic flagged for the organization's review, points to messages by ID and carries no message content. A developer who reads a case with the Claude API's beta Get Review Case endpoint (`GET /v1/compliance/review/cases/{case_id}`) finds an `item_id` paired with a `user_profile_id` in entries such as `{"item_id": "item_id", "user_profile_id": "user_profile_id"}`. The array that collects these entries is named `transcripts`.